A developer adding a convenience function to the Anthropic SDK for Go lets callers pass any number of trailing arguments, then tacks one extra item onto what they passed before handing it along. A reviewer marks the line, and she wants to know why something so ordinary is a problem.

The repository's own rules in `REVIEW.md` of anthropics/anthropic-sdk-go report `append` onto a variadic parameter as Important. A variadic parameter is the one that collects a function's variable number of trailing arguments into a slice. The stated risk is that `append` on it can write into the caller's slice, changing data that belongs to whoever called the function.

The rule gives two fixes: combine the values with `slices.Concat`, or build a new slice. She picks one of these and drops the `append` on the parameter.